**Q: So my Android app finally gets into a Zoom meeting through the Meeting SDK, which felt like the hard part. What am I supposed to be handling while the meeting is running, and what happens after that?**

Once the join or start request has gone through, the app is at step five of the six-step Android Lifecycle Workflow in the Zoom plugin, a partner-built Claude plugin in Anthropic's knowledge-work-plugins repository. That step is in-meeting event handling. The guide lists events for audio, video, chat, share, BO (the guide's own abbreviation) and recording, with the condition "where enabled", so the list applies to features that are turned on. Step six closes the sequence: the app leaves or ends the meeting and then performs release and cleanup.